**What does a hook see when Claude Code asks me a multiple-choice question?**

*I want my hook to log the little pick-one prompts Claude sometimes shows. What tool is that, and what's in the payload?*

That is the `AskUserQuestion` tool in Claude Code, which puts between one and four multiple-choice questions to the user. A `PreToolUse` hook finds them in `tool_input.questions`, an array. Each item has a `question` string, a short `header`, an `options` array, and an optional `multiSelect` flag. Every option carries a `label` and a `description`. A one-question array looks like this:

```json
[{
  "question": "Which framework?",
  "header": "Framework",
  "options": [
    {"label": "React", "description": "Component library"},
    {"label": "Vue", "description": "Progressive framework"}
  ],
  "multiSelect": false
}]
```